Getting the advisor's approval before any write, keeping connector-reading subagents from calling a connector's write or send tools, and running arithmetic in a shell that never sees document text are three safeguards the runtime does not enforce. They hold only through the model following written instructions. The README of Anthropic's Claude for Financial Advisors plugin states this in its security considerations, contrasting these three rules with the plugin's structural tool restrictions.